**`envHelper` and `envHelperTtlSec` for managed MCP servers in Claude Desktop**

`managedMcpServers[].envHelper` is a string that names a helper executable. That executable prints environment variables as JSON for a managed stdio MCP (Model Context Protocol) server. Its companion, `managedMcpServers[].envHelperTtlSec`, is an integer that caps how old a cached `envHelper` result may be, measured in seconds, with a default of 300. Claude Desktop added both subfields to its managed configuration in v1.21459.0 on 2026-07-14.